**Q: We're an in-house privacy team covering the US and EU, and honestly I don't know where to begin with a watchlist. Does Anthropic's regulatory-legal plugin suggest a starting set?**

It does. The source catalog for the plugin's reg-feed-watcher skill, in the claude-for-legal repository, offers a starter pack, a suggested set of sources, for a privacy-focused in-house team covering the US and EU. On the US side it lists the Federal Register with FTC and HHS/OCR agency filters, FTC RSS, CFPB, the California AG, the California Privacy Protection Agency (CPPA) by email, and the New York AG by page watch. For the EU and UK it lists EDPB, ICO, CNIL and DPC Ireland by page watch. IAPP and the Future of Privacy Forum (FPF) complete the pack as secondary sources.